**I've been reading how the proposal-builder skill in Anthropic's Small Business plugin deals with missing job information. My understanding is that Claude gets exactly two options for each unknown. Is that right?**

Yes. The skill calls these unknowns gaps: information that is missing from discovery (the details gathered about a customer's job) and that would change the price. Its rule is that "Every gap resolves one of two ways, and never a third." Claude either asks the business owner, or it assumes in writing. Asking applies when the answer materially changes the price and the owner can get it quickly. Assuming in writing applies when the job needs to move, and the assumption then appears in the proposal text that the customer sees.